**Fields in the Claude Tag connect form for Linear**

The connect form for Linear, opened from Claude Tag's Claude's connectors tab, has two fields:

| Field | Value |
| :- | :- |
| Claude's API key | The API key from Linear |
| Allowed websites | `api.linear.app` (preset) |

"Claude's API key" receives the personal API key that the admin created in Linear for Claude. "Allowed websites" arrives with its value already set to `api.linear.app`.